# Side by Side: One Skilled Agent in Python and TypeScript

Teams that move a service between languages can carry a Claude Managed Agents definition across almost unchanged. The two snippets below create the same agent on `claude-opus-5-6`, equipped with two skills (on-demand, filesystem-based resources that supply domain expertise). Agent creation uses the `managed-agents-2026-04-01` beta in either language.

The TypeScript SDK takes a single object and the call is awaited:

```ts
const agent = await client.beta.agents.create(
  {
    name: "Financial Agent",
    model: "claude-opus-5-6",
    system: "You are a financial analysis agent.",
    skills: [
      { type: "anthropic", skill_id: "xlsx" },
      { type: "custom", skill_id: "skill_abc123", version: "latest" },
    ],
  }
);
```

The Python SDK takes keyword arguments, with each skill as a dictionary:

```python
agent = client.beta.agents.create(
    name="Financial Agent",
    model="claude-opus-5-6",
    system="You are a financial analysis agent.",
    skills=[
        {"type": "anthropic", "skill_id": "xlsx"},
        {"type": "custom", "skill_id": "skill_abc123", "version": "latest"},
    ]
)
```

Three things stay constant. The method is `client.beta.agents.create` in both languages, because skills belong to the agent definition. The field names are identical, including the underscore in `skill_id`. And a single `skills` array carries both the pre-built Anthropic skill and the organization's custom skill.

When porting, don't read meaning into the uneven use of `version`. Deleting `version: "latest"` from the custom entry changes nothing, since `"latest"` is the default, and adding it to the `xlsx` entry is equally valid. To hold either skill at a fixed release, replace `"latest"` with a specific version number. That option is open to Anthropic skills as well as custom ones.